**Checkpointing: what it captures and for how long**

Checkpointing is the step that Claude Managed Agents (beta) performs on a session's sandbox when the session goes idle. It captures the complete sandbox state: the filesystem, the packages that were installed, and any files that the agent produced. Retention is limited to 30 days, counted from the moment the sandbox was created. Using the session during that period doesn't restart the clock or add any time.